Before users of a newsletter-drafting tool connect their Claude organizations to pay for their own usage, the developer shows one question: "Do you have a credit balance?" Several answer yes, yet their balance can't cover the requests.

For Linked billing, a beta feature of Claude Platform OAuth, the kind of credit matters. Credit bought in the Claude Console for the billed organization can pay for these requests, and an organization with invoiced billing is invoiced for them. Some promotional credits from Anthropic can't pay, including the monthly API credits that come with Claude Max, Ultra, and Team plans. Credits from Anthropic's partner, VC, and startup programs aren't eligible either.

A better question asks whether the organization bought its credit in the Claude Console or has invoiced billing, and lists the excluded credits by name.